Data infrastructure, a dimension of the readiness matrix in Anthropic's Enterprise AI Transformation Guide, is scored from 1 to 6 in three steps. Legacy systems with limited cloud correspond to 1-2, the "Building foundation" level. Hybrid cloud with basic DevOps corresponds to 3-4, "Growing capability." A cloud-native organization with a strong engineering team scores 5-6, which the matrix labels "Transformation ready."